Getting a JSON Web Token for a cobrowse participant takes one request. The client sends three JSON values, `role`, `userId` and `userName`, where `role` is 1 for a customer and 2 for an agent. Back comes an object such as `{"token": "eyJhbGciOiJIUzI1NiIs..."}`, with the JWT in `token`. That request is a POST to the base URL of the Zoom Cobrowse SDK token server, written as `https://YOUR_TOKEN_SERVICE_BASE_URL` in the Zoom plugin's cobrowse guide.